A freelance integrator named Tomás built a small tool that removes departing staff from their groups for a hospital network, and a design studio now asks whether he can set up the same tool for them. Before quoting the work, he needs to know whether it would run for any organization that uses Claude.

His tool calls the Remove RBAC Group Member endpoint of the Claude API, `DELETE /v1/organizations/rbac_groups/{rbac_group_id}/members/{user_id}`, which takes a User out of an RBAC Group. That endpoint belongs to the RBAC Groups API, and the RBAC Groups API is available to Claude Enterprise organizations only. The first question for the studio is therefore whether it is a Claude Enterprise organization. If it is not, this endpoint is unavailable to it. If it is, the tool still cannot alter groups with source type `"scim"`.